Termination needs no further inspection, while idleness does. A Go client streaming Claude Managed Agents events leaves right away once the session is terminated, but on an idle status it first reads the stop reason and stays if that is `"requires_action"`, meaning the session is waiting on the client. In the Anthropic Go SDK (beta namespace), the unconditional case is `BetaManagedAgentsSessionStatusTerminatedEvent` and the conditional one is `BetaManagedAgentsSessionStatusIdleEvent`. Each exits with `break events`, aimed at the labeled loop.

```go
events:
for stream.Next() {
    current := stream.Current()
    switch event := current.AsAny().(type) {
    case anthropic.BetaManagedAgentsSessionStatusTerminatedEvent:
        break events // always
    case anthropic.BetaManagedAgentsSessionStatusIdleEvent:
        if event.StopReason.Type != "requires_action" {
            break events // only here
        }
    }
}
```